**Q: I assumed each Claude Code session could listen to just one channel, so I've been keeping two terminals open, one for Telegram and one for fakechat. Is there a better way?**

A single session can take both. The `--channels` flag, which enables channel plugins for a Claude Code session, accepts several plugins separated by spaces:

```bash
claude --channels plugin:fakechat@claude-plugins-official plugin:telegram@claude-plugins-official
```

Channels are MCP servers, installed as plugins, that push events into the session you have open, and they are in research preview. Each plugin you list needs to be installed beforehand with `/plugin install`, and Telegram still needs its bot token and account pairing. If a plugin isn't installed or isn't on the approved allowlist, the startup screen shows a warning line naming the problem.